Later in AI Fluency for Scientists (beta) on Claude Academy, learners hand Claude a document that they created in the data-sharing lesson, so it needs to be saved in a place where they can find it again. That document is the downloaded file named "sharing rules", which records their own decisions about what material an AI tool may receive.